How does a chat widget exchange messages with the host that renders it and with the MCP server behind it? In an MCP app, that widget ↔ host ↔ server messaging goes through the `App` class API. The API, together with lifecycle and supersession, is written up in `references/apps-sdk-messages.md`, which ships with the `build-mcp-app` skill in Anthropic's `mcp-server-dev` plugin.